Marcus was given delegated administration of Claude in Slack at his insurance firm, which is on the Enterprise plan. While cleaning up old credentials he removed two unused sets without trouble, but he isn't allowed to remove a third.

Marcus holds the **Claude Tag Admin** permission for Claude Tag, the Claude app in Slack, and the sets he is removing are bundles, each of which holds credentials. An Owner or a Claude Tag admin can delete a bundle by choosing **Delete bundle** from the menu on its page. There is one exception: only an Owner can delete a bundle that a channel rule names.

If a channel rule names the third bundle, Marcus has to ask an Owner to delete it. He should mention that when a bundle is a channel rule's only one, deleting it also removes the rule's environment.